**Reading the button to see where things stand**

Two developers at a wedding-planning marketplace disagree about whether their Claude setup is done. One says that it was completed yesterday, and the other suspects that a form was abandoned. They can settle it by looking at one button on the Claude page in the Google Cloud console.

For Claude Models on Google Cloud (Anthropic managed), the label reflects the state of the Anthropic organization:

- **Open Claude Console** means that the organization is active. Clicking it makes Google Cloud check the person's IAM access and then redirect the browser to `platform.claude.com`, already signed in to the new organization.
- **Finish Setup** means that the organization exists but its setup is incomplete. An administrator has to finish the organization details form.

Of the three predefined IAM roles, only `roles/claude.admin` on the project lets someone open the Claude Console.